**The attachment adapter (`attachments.ts`)**

`attachments.ts` is the attachment adapter of the assistant-ui × Claude Managed Agents quickstart, and it runs when a CSV is dropped on the composer. It awaits `initialize()` so that a session exists, uploads the file to the Files API, and mounts it read-only into the sandbox with `sessions.resources.add`, where it lands under `/mnt/session/uploads/`. All of this happens before the message is sent. The message only tells the analyst agent where the file is, and the mounted file shows as a chip on the thread.